**Q: What's the difference between measuring my cost shortlist and running hillclimb? Both seem to cut Claude API spend.**

Both require that your project already has an eval, and they differ in who picks the candidates. Measuring the shortlist tests the levers that the cost-optimization workflow already ranked for you: one change at a time against the eval, keeping or reverting each. The alternative runs its own search instead of following that list:

```
/claude-api hillclimb
```

Give it the goal "Cut cost per request". Either route is a valid next step in a cost report. If there is no eval yet, neither applies, and `/claude-api build-eval` is the command that builds a fuller one than the workflow's minimal recipe.